**Is the default timeout in the Anthropic C# SDK a fixed number?**

No, it depends on the request's `MaxTokens` value. For non-streaming requests to the Claude API, the default is 10 minutes. When `MaxTokens` is below 20,000, the SDK applies a shorter default, which can go as low as 30 seconds. A request like this one falls into the shorter range, so don't plan on a full 10 minutes for it:

```csharp
MessageCreateParams parameters = new()
{
    MaxTokens = 1024,
    Messages = [new UserMessageParam { Content = "Hello, Claude" }],
    Model = Model.ClaudeOpus5_6,
};
```

These defaults describe non-streaming calls such as `client.Messages.Create`. To choose the duration yourself, set the `Timeout` option on the client or for one call through `WithOptions`.